**Rows say `"grade": true`, run finished cleanly, yet no scores render under any of my two metrics. Viewer bug?**

The viewer is behaving as designed. For evals in the `/claude-api build-eval` layout, the report adapter takes per-case scores from the `grade` field of each `results.jsonl` row and from no other place. A bare bool such as `true`, or a bare number, next to several declared metrics renders as a dash in every metric column.

Once `_state.json` declares more than one metric under `metrics`, `grade` must be a `{metric_id: number}` dict. With metrics declared as `precision` and `recall`, for example:

```json
"grade": {"precision": 1.0, "recall": 0.0}
```

Putting the scores in some other field on the row won't fix it, because the adapter never looks there.